A Claude Managed Agents (beta) session stays tied to the agent version selected when the session was created, even if the agent is edited later. This holds because an edit that changes the agent adds a new immutable version and leaves earlier ones as they were. The mechanism is agent versioning, and it explains why the platform stores agents as persisted objects of their own, separate from sessions.